**When `stamp_elapsed` runs and where it writes**

`stamp_elapsed(messages, clock)` adds the team's elapsed-time line to the newest user message in the Python Claude Cookbook recipe "Multi-agent teams under latency pressure and budgets". The agent loop calls it right before every Messages API call. On turn one it follows the task prompt; later it extends the last tool result, beside any messages from other agents. Stamping at send time means waits on helpers or slow tools are counted. A first-turn message looks like this:

```python
{"role": "user", "content": [
    {"type": "text", "text": "Find the best settings for our process."},
    {"type": "text", "text": "[elapsed 192s]"},
]}
```